**How do I explain to Claude Fable 5.1 what a summary is *for*? When my code asks it to condense a chat, I want a handoff note that the next context can work from.**

State the purpose in the summarization instruction. For client-side compaction, where your code replaces a long history with a summary, Anthropic's recommended instruction for Claude Fable 5.1 begins this way:

```text
Summarize the transcript inside <summary></summary> tags. Include relevant information in the summary such that this conversation will be continued by a new context window without needing to redo work or be reprovided with relevant constraints or context.
```

These two sentences set the output format and the goal: a new context window picks up the conversation without repeating work and without being given the constraints again. The full instruction goes on to list six kinds of content to preserve. Server-side compaction already tells the model what to retain, so this text is for client-side use.